**If I skip the approval option entirely, does the browser agent fall back to some default prompt?**

No fallback exists. Claude's browser toolset, in beta in the Python and TypeScript SDKs, takes a constructor option named `confirm`. When you leave it out, nothing is asked and calls simply run, subject to whatever other checks you configured, such as a URL policy.

When you pass a callable, the SDK invokes it ahead of each call that is about to execute, whichever action it is. Your function can decide in code or hand the question to a person, then approve or block the action.

One exception to "optional" applies: enabling `javascript_exec` or `file_upload` without a `confirm` callable makes the constructor raise a configuration error.